**My script reads a Claude Managed Agents agent's tools, edits one, and writes the list back. Any traps with custom tools?**

Watch `permission_policy` (`permissionPolicy` in Java and PHP, `PermissionPolicy` in C# and Go). Whenever you update an agent or a session, every custom tool in the request needs its `permission_policy` included. A custom tool sent without it falls back to `always_allow`, replacing whatever policy you had configured.

A read-modify-write script is exactly where this can slip through, so inspect the outgoing request and confirm that each custom tool still carries the field. Keep in mind too that on an agent update the `tools` array you send replaces the stored one in full, so it must list every tool you want to keep. Claude Managed Agents is in beta.